Claude Cowork is Claude working directly with a person's files, folders, and apps. It reads the material it finds there, edits it, and produces real outputs. The work is organized as a task: the person describes what is needed, Claude plans and carries it out on those files and apps, and the person steers while it proceeds.